**How to route Safety Notice files with Python**

A Safety Notice is how Anthropic sends a request to respond, a warning or a question in Enterprise Frontier Safeguards (beta). This function takes one parsed notice file and produces a ticket:

```python
NEXT_STEP = {
    "response_requested": "Write the response file",
    "question": "Contact the Anthropic account team",
    "warning": "Read the warning",
}

def ticket(notice: dict) -> dict:
    return {
        "key": notice["id"],
        "scope": notice["case_ids"] or "organization",
        "next_step": NEXT_STEP[notice["kind"]["type"]],
        "text": notice["message"],
    }
```

1. **Read the files.** Each one is at `review-notices/<id>.json` in the Case bucket, and its `id` starts with `rvn_`. Anthropic never changes a notice file, so one read per ID is enough, and the ID works as the ticket key.
2. **Set the scope.** `case_ids` holds the `id` of each Safety Case (a request to investigate messages) that the notice concerns. It can list several. When it's empty, the subject is your organization as a whole, so don't discard the notice as malformed.
3. **Choose the step from `kind.type`.** Answer `response_requested` by writing the response file for the case. Answer `question` through your Anthropic account team. The step shown for `warning` is this example's own choice.
4. **Size the text field.** `message` has up to 2,000 characters. It never quotes a Transcript, the readable copy of a prompt and Claude's response, so reviewers open the Transcript separately to see that content.

The router has one gap: it sees only the notices that exist as files, and Anthropic doesn't write every notice that way. The Safety Cases API lists every Safety Notice, so a complete queue polls that API.